`authorization_token` is an optional string field of an `mcp_servers` entry in the MCP connector, the beta feature of Claude's Messages API for remote Model Context Protocol (MCP) servers. It carries an OAuth authorization token and is used when the server requires one. This field is how the connector supports OAuth Bearer tokens for authenticated servers.

```json
{
  "type": "url",
  "url": "https://example-server.modelcontextprotocol.io/sse",
  "name": "example-mcp",
  "authorization_token": "YOUR_TOKEN"
}
```